Displaying the money a Claude Managed Agents session has accrued so far takes two pieces of data: a quantity and the currency it is counted in. The platform delivers both as one `{amount, currency}` object. Fractions of a cent do not survive, because the figure is rounded to the nearest whole cent before it is reported. A dashboard finds this object under `list_cost` in the cumulative usage snapshot event, `session.usage`.